For Claude to know a sales team's pipeline, its accounts and the report formats leadership expects, the team wires up connectors, context and skills in Claude Cowork. That setup for sales is one of the listed learning topics of an on-demand Anthropic webinar featuring Travis Bryant and Brittney Tong, titled "How Anthropic's sales team run their week with Cowork."